**Q: I've got sending working with the Zoom Mail REST API. What else can it do? I'd love a quick tour of the other main endpoints.**

The Zoom Mail reference in the partner-built Zoom plugin for Claude lists four key endpoints besides sending. A POST to `/emails/mailboxes/{email}/messages` creates or adds a message to a mailbox. A POST to `/emails/mailboxes/{email}/drafts` creates a draft, and a POST to `/emails/mailboxes/{email}/labels` creates a label. The one GET is `/emails/mailboxes/me/profile`, which returns the mailbox profile, including an `email` field:

```javascript
const profile = await fetch(
  'https://api.zoom.us/v2/emails/mailboxes/me/profile',
  {
    headers: { 'Authorization': `Bearer ${accessToken}` }
  }
).then(r => r.json());

console.log('Email:', profile.email);
```

The profile path uses `me` where the three POST paths take a mailbox address.